An unexpected departure at the top of the Model Context Protocol (MCP) project could have left its leadership and its decision-making authority in doubt. The governance document named two Lead Maintainers (BDFLs), Justin Spahr-Summers and David Soria Parra, yet said nothing about the case in which either of them, or both, stepped out of the role. Closing that gap was one of the two reasons given for SEP-2085, "Governance Succession and Amendment Procedures", which was created on 2025-12-05 and has since reached Final status.